The `usage.speed` field in a Claude Messages API response reports the speed at which the request ran. It holds one of two values, `"fast"` or `"standard"`. Fast refers to fast mode, a faster inference configuration of the same model that a request opts into with `speed: "fast"`. With the Anthropic Python SDK, the field is an attribute of the response's `usage` object:

```python
client = anthropic.Anthropic()

response = client.messages.create(
    model="claude-opus-5-5",
    max_tokens=1024,
    speed="fast",
    messages=[{"role": "user", "content": "Hello"}],
)

print(response.usage.speed)  # "fast" or "standard"
```